Devon maintains a shift-planning MCP server used only by the nurseries his family owns. He wants to give staff extra ways into the MCP App that the server provides in Claude, and he assumes this means applying to Anthropic's public catalog first.

The feature is entry points for an MCP App, and his assumption is wrong for his case. His server is a custom connector, added to Claude by entering its URL, and a custom connector needs no listing to use entry points where they are available.

The rule is tighter for a directory connector, an MCP server listed in Anthropic's directory after review. There, entry points work, where available, only under a Verified listing. Devon can build them on his custom connector without submitting anything. Should he later publish to the directory, entry points would work through that listing only if it carries the Verified label.